"Verify and share" is the fourth and last teaching section of Claude Academy's "Claude Code in action" course. It has two lessons: "Trust it: Verifying unsupervised runs" comes first, and "Plugins" comes second. The section follows "Automate repeat work", and the course quiz comes directly after its "Plugins" lesson.